A scheduled listener (an event-driven TypeScript script) in the email-agent demo of Anthropic's claude-agent-sdk-demos repository is handed a timestamp and no email, so it has to fetch mail itself. The `daily_summary` example retrieves up to 100 unread emails by running a Gmail search inside its handler:

```typescript
const api = new EmailAPI();
const unread = await api.searchEmails({ gmailQuery: "is:unread", limit: 100 });
```

The method is `searchEmails`, and the class that provides it is `EmailAPI`, brought in with `import { EmailAPI } from "../../email-api";`.